Closing a matter in the Litigation Counsel Plugin (litigation-legal), from Anthropic's claude-for-legal repository, does not erase its record. The entry remains as searchable history, while `/portfolio-status`, the command that rolls up the portfolio, leaves closed matters out of its active rollups by default. The file that holds these entries, open and closed alike, is `_log.yaml`. Portfolio state is defined by that file, and the README's instruction about it is brief: "Keep it clean."